Priya is planning a dashboard for a tutoring company and wants it to react when lessons start, when students come and go, and when a tutor shows their screen. She needs to know which notifications Zoom can push to her server. The partner-built Zoom plugin for Claude, in the anthropics/knowledge-work-plugins GitHub repository, has a use case called "Meeting Details with Event Subscription" that lists six meeting webhook events. A webhook is a message Zoom sends to an HTTPS endpoint when something happens. The six events form three pairs:

- The meeting itself: `meeting.started` and `meeting.ended`
- Attendance: `meeting.participant_joined` and `meeting.participant_left`
- Screen sharing: `meeting.sharing_started` and `meeting.sharing_ended`

Those pairs cover all three things Priya wants. She configures event subscriptions once, through the Zoom Marketplace portal or the API, and her endpoint then receives the events.